# Worked example: network rules for a build agent on macOS (Python Agent SDK)

Suppose an agent built with the Claude Agent SDK for Python builds a project through sandboxed Bash commands. The build downloads packages from one host, must never contact a second host, uses one XPC/Mach service, and has designated proxy ports. The host names, service name and ports below are placeholders.

```python
from claude_agent_sdk import ClaudeAgentOptions

options = ClaudeAgentOptions(
    sandbox={
        "enabled": True,
        "network": {
            "allowedDomains": ["packages.example.com"],
            "deniedDomains": ["uploads.example.com"],
            "allowMachLookup": ["com.example.helper"],
            "httpProxyPort": 8080,
            "socksProxyPort": 1080,
        },
    }
)
```

The `network` value is a `SandboxNetworkConfig`. Because `packages.example.com` is in `allowedDomains`, sandboxed processes can access it without approval. `uploads.example.com` is in `deniedDomains`, so they cannot access it. That would hold even if someone later added the same host to `allowedDomains`, since the deny list takes precedence. Both keys are `list[str]` with a default of `[]`.

`allowMachLookup` lists the XPC/Mach service names to allow. It is also a `list[str]` that starts empty, it works on macOS only, and an entry may end in a wildcard.

The last two keys are integers that default to `None`. `httpProxyPort` sets the HTTP proxy port for network requests, and `socksProxyPort` sets the SOCKS proxy port.

One limit remains on the domain lists. The built-in Claude Code sandbox proxy applies the allowlist according to the requested hostname, and by default it doesn't terminate or inspect TLS traffic. Domain fronting and similar techniques can potentially bypass the allowlist as a result. The secure deployment guidance describes how to configure a TLS-terminating proxy.